**WSL sessions stopped working in Claude Desktop after IT pushed a policy. I set `disableWslSessions` to `false` for my own account and nothing happened. Why?**

Claude Desktop ignores a per-user `false` for that key. Once a Windows device has a Claude Desktop profile or policy, the app refuses sessions in Windows Subsystem for Linux (WSL) unless machine policy, the registry policy under `HKLM`, sets `disableWslSessions` to `false`. The refusal applies even when the policy leaves your local configuration in place and manages only something like updates.

Ask your administrator to add `disableWslSessions` with the value `false` to the machine policy. It is an app-behavior key, so adding it doesn't by itself make the policy replace the rest of your configuration.